Owners of a desktop 3D printer ask its troubleshooting bot narrow questions, such as the nozzle temperature for one filament. The developer trims the returned evidence with keyword matching, because each manual page comes back whole.

A better fix is to restructure what goes in. On the Claude Messages API, citations of a `search_result` block identify slices of whole text blocks in its `content` array, so smaller blocks give finer-grained citations. One block per topic works well for this manual:

```json
{
  "type": "search_result",
  "source": "kb://manual-filaments",
  "title": "Filament Settings",
  "content": [
    {"type": "text", "text": "PLA: set the nozzle to 200 C."},
    {"type": "text", "text": "PETG: set the nozzle to 235 C."},
    {"type": "text", "text": "Storage: keep spools dry."}
  ],
  "citations": {"enabled": true}
}
```

A citation of the PETG line has `start_block_index` 1 and `end_block_index` 2, and its `cited_text` holds that line alone. With everything merged into one block, every citation would return the full text.